Suppose an organization wants the `user_profile.enforcement_action_opened` and `user_profile.enforcement_action_resolved` events delivered to `https://example.com/anthropic-webhooks` under the label "Enforcement actions". The curl command below sets that up through the Claude API, passing the API key as a bearer token along with the required beta header:

```bash
curl https://api.anthropic.com/v1/organizations/webhooks \
  -H 'Content-Type: application/json' \
  -H 'anthropic-version: 2026-10-21' \
  -H 'anthropic-beta: webhooks-2026-10-07' \
  -H "Authorization: Bearer $ANTHROPIC_API_KEY" \
  -d '{"enabled_events": ["user_profile.enforcement_action_opened", "user_profile.enforcement_action_resolved"], "url": "https://example.com/anthropic-webhooks", "name": "Enforcement actions"}'
```

Provided Anthropic has turned the beta on for the organization, the result is a new organization webhook endpoint, whose `signing_secret` must be stored from the response.